RAG activation in Claude projects is handled automatically and depends on the size of the project knowledge; the user does not decide when it is used. RAG stands for retrieval augmented generation, a mode in which Claude searches the uploaded files instead of loading them all at once. Whenever possible, projects use in-context processing for optimal performance. The feature is part of the Pro, Max, Ultra, Team, and Enterprise plans.